A real-estate listing assistant running on Claude Sonnet 5.5 shows no errors in its logs. Still, the team knows that a templating step sometimes rewrites the system prompt mid-chat. They want to measure how often live conversations carry outdated reasoning, without altering what users get.

Rewriting `system`, `tools`, or an earlier message makes later thinking blocks fail the Claude API's prefix check. On Claude Sonnet 5.5, such a request might get no error, and the failing blocks then reach the model. Three steps reveal them in production:

1. Send the beta header `thinking-binding-controls-2026-08-01`.
2. Leave `thinking.block_binding.prefix_mismatch_behavior` unset.
3. Log the `input_transformations` array from each response.

Blocks that failed and got through appear as `thinking_mismatch_allowed` entries. The header adds the array and leaves what the model receives unchanged, which suits observing live traffic. Requests can still get the 400 error, so the code catches that too.